**Sending extra HTTP headers from Claude Desktop on 3P**

A gateway or provider may need extra headers on model requests, and Claude Desktop on third-party (3P) offers two ways to send them. If the value varies by chat, task or Code session, as a client's code does, give a tag a `header`. If the header belongs on all inference requests, as with tenant routing or an org ID, set `inferenceCustomHeaders`, which works with every provider.